**Q: Security posture results endpoint, Compliance API, HTTP 404. Causes?**

Work through these for the organization that you called it for:

- It is on a plan other than Claude Enterprise.
- It is a Claude Console organization.
- Its Security posture page in claude.ai Organization settings has been turned off. The 404 lasts until the page is turned on, and a key for the parent organization receives it too.

One case remains after those checks. Some organizations get 404 although the page was not turned off and all three availability conditions hold: Claude Enterprise, Security posture available to the organization, and the Compliance API enabled on its parent organization. A 404 therefore doesn't prove that a condition is missing.